A robotics startup uses Claude Sonnet 5 for three jobs: writing release notes, running an agent that reworks motor-control firmware across many files, and occasionally attacking a timing fault that nobody has solved. The lead engineer wants to know how hard the model should work on each.

The effort parameter, which trades token spend against intelligence, has a level for each case. Release notes suit `high`, the default on Claude Sonnet 5, which balances token usage and intelligence for most use cases. The firmware agent suits `xhigh`, short for extra high, the recommended setting for the hardest coding and agentic work. For the unsolved fault, where spending is no concern, `max` gives absolute maximum capability with no constraints on token spending.

At all three levels, `max_tokens` should leave headroom for thinking and tool calls, or answers may be truncated.